**I'd rather not edit every call site. Can a workspace on Claude Platform on AWS set the inference geography once for all requests that don't specify it?**

Yes. Configure `default_inference_geo` on the workspace. When a request leaves out the `inference_geo` parameter, which selects where inference runs, Claude Platform on AWS uses the workspace's `default_inference_geo` if one is configured. With no workspace default, the request falls back to `global`, where inference can route to any Anthropic-operated data center worldwide at standard pricing.

There are two workspace-level inference geography controls, `default_inference_geo` and `allowed_inference_geos`, and Claude Platform on AWS offers both. A US geography carries a 1.1x pricing multiplier.